**Why SEP-2322 reuses `InputRequiredResult` instead of an error code**

`InputRequiredResult`, the result through which a Model Context Protocol server asks a client for more input, doubles as the recovery path for missing input in SEP-2322 (Multi Round-Trip Requests, Final, created 2026-02-03). The authors discussed a specific application-level error code and decided against it, because a client may not have enough information to recover in all scenarios. Having the server request the necessary information again ensures the client can always recover. The SEP preserves this design as accepted; the current specification is authoritative.